**Q: After I edit the allowed folders list, what happens to SSH host engines that were validating paths without Claude Desktop?**

That depends on whether Claude Desktop can reach them. On Linux and macOS hosts, a Claude Code engine started by Claude Desktop 6.6395.0 or later can check file paths against `allowedWorkspaceFolders` itself when the app doesn't answer within about 10 seconds.

Once Claude Desktop has read your change to the list or to its read-only entries, it tells the engines that it can reach to stop checking paths themselves. Engines that haven't been told, for example because Claude Desktop is disconnected from that SSH remote session, keep checking paths against the old list.